A general counsel, Beatriz, once walked into a vendor call without having looked at the paperwork, and she wants earlier warning of what her schedule demands. The daily brief of the `/brief` skill, in the legal plugin of Anthropic's anthropics/knowledge-work-plugins repository, covers the calendar when one is connected. Running `/brief daily` has Claude look for three things there.

First come today's meetings that need legal prep, such as board meetings, deal reviews and vendor calls. Second are upcoming deadlines this week, namely contract expirations, filing deadlines and response deadlines. Third are recurring legal team syncs. The time spans differ: meetings needing prep are checked for today, while deadlines are checked for the week. Beatriz's next vendor call would be picked up on the morning it takes place.